For the terminal-year target margin in a discounted cash flow model, Claude is pointed to the peers' median EBITDA margin. The sensitivity analysis spans the peers' 25th to 75th percentile EV/EBITDA, while their median EV/EBITDA gives the range for the terminal exit multiple. Revenue assumptions are benchmarked to the median peer growth rate, and the model's implied P/E is compared with the median peer P/E. This comps-to-DCF mapping comes from the DCF command in the financial-analysis plugin of Anthropic's anthropics/financial-services repository.